**Can a script still use tools once the turn is over?**

Often it can. Take the primary thread of a Claude Managed Agents (beta) session with async tools, where scripts usually outlive a stop. Only two stops make their further calls fail, silently and with no event: a refusal and the budget. Calls remain possible when the tool use limit or the compaction limit was reached, reported as `tool_use_limit_reached_error` and `compaction_limit_reached_error`, and after other stops from a `session.error` whose `retry_status` type is `exhausted`. They also remain possible after a billing failure, although the `auto` permission policy can then deny a call on account of the `billing_error`.